A game studio generates long branching dialogue scripts, some near 200,000 tokens. The developer stitches each one together from several requests, because the synchronous Messages API limit on models such as Claude Fable 5.2 and Claude Haiku 5.5 is 128K output tokens.

A beta option on the Message Batches API raises the ceiling. With the `output-300k-2026-03-24` beta header, these models support up to 300k output tokens:

- Claude Opus 5.5, Claude Opus 5, Claude Opus 4.8, Claude Opus 4.7, and Claude Opus 4.6
- Claude Sonnet 5.5, Claude Sonnet 5, and Claude Sonnet 4.6
- Claude Haiku 5.5

Three conditions apply together: the request goes through the Message Batches API, it carries the header, and it uses one of those models. Claude Fable 5.2 is not among them, so a single-request script of 200,000 tokens calls for a listed model such as Claude Opus 5.5.